**Q: MCP, MRTR followed by a task: where exactly does one phase stop and the other start?**

SEP-2663, the MCP Tasks Extension proposal created 2026-04-27, draws the line by response type. The multi round-trip request (MRTR) phase, in which the server gathers input synchronously, is over as soon as the server returns any `resultType` other than `"input_required"`. At that moment the `inputRequests` keys from the MRTR phase are consumed.

The task phase starts with `CreateTaskResult`, the response carrying the task handle for asynchronous execution. From there the task keeps its own `inputRequests` keys, independent of the earlier ones. Both flows use the same field names, but their state is separate. The proposal has Final status and is retained as a historical record, so the current MCP specification decides where the two differ.